Grace supports a call-coaching product, and her new intern asks what the app should do with messages arriving on Zoom's control connection, and what happens when it drops. The low-level RTMS connection example in the Zoom plugin, from Anthropic's knowledge-work-plugins repository, handles two message types on the signaling socket. Type 2, the handshake response, triggers a connection to the media server at `msg.media_server_url`. Type 12, a keep-alive request, is answered with type 13 and the same timestamp.

```javascript
signalingWs.on('message', (data) => {
  const msg = JSON.parse(data);
  switch (msg.msg_type) {
    case 2:
      connectMediaServer(msg.media_server_url);
      break;
    case 12:
      signalingWs.send(JSON.stringify({ msg_type: 13, timestamp: msg.timestamp }));
      break;
  }
});

signalingWs.on('close', (code, reason) => {
  // Implement reconnection logic
});
```

RTMS does not reconnect automatically, so the intern must add retry logic in the `close` handler.